**Q: If I update the tools on a multiagent session in Claude Managed Agents, do all the agents in it pick up the change?**

Only part of it. In Claude Managed Agents (beta), when you update a multiagent session's tools, new `allowed_domains` and `blocked_domains` lists on the web tools of the agent the session runs carry over to all the other agents. Each agent becomes subject to the new lists starting with its next turn.

What doesn't carry over is which tools those other agents have enabled and which permission policies they use; both stay as they were. Changing them takes an update to each agent followed by a new session. As with any session tools update, the session must be `idle`, and the update replaces the full `tools` array.